**Q: Our proxy fix is days away, and one stuck Claude Code session keeps getting picked up by our self-hosted runners, hanging, and getting picked up again. I assumed it would end once the runner stopped it. How do I make it quit?**

Archive the session in claude.ai/code. That stops the retries.

The runner stopping the session doesn't end the cycle. When a proxy blocks the first message, the session keeps that message pending, and a runner that can serve the session's owner picks the session up again. Until you change the proxy, the session waits the same way each time.

Once the proxy passes the session's event stream through unbuffered and lets it stay open, start a new session and check that Claude answers. Self-hosted environments are in public beta on Team and Enterprise plans.